To authenticate an event sent to PagerDuty, a caller puts a `routing_key` in the body of the request and leaves out the `Authorization` header entirely. That rule applies to requests aimed at `https://events.pagerduty.com`, the base URL of PagerDuty's Events API v2. The claude-tag-plugins `pagerduty-api` skill documents it this way in `references/api.md`, where the routing key alone is what authenticates the call.